Priya runs operations for a regional furniture retailer. Every morning she has questions about the company's numbers, and the data she needs lives in Sigma, but she does most of her thinking and writing in conversations with Claude. She would like to look at that data without leaving the conversation.

The Sigma connector, listed in the Claude marketplace, is built for this. Its listing says users can explore, search, and query their data in Sigma directly from the Claude interface. Because the connector reaches Sigma from inside Claude, Priya's question and the data that answers it stay in one place. To set it up, she opens the Sigma page in the Claude marketplace and chooses "Add to Claude." Among the tools it provides are `search` and `query`.